**I read that structured outputs qualify for zero data retention, so I take it nothing from my Claude API request sticks around, schema included?**

The schema is the exception. Zero data retention (ZDR) processing covers your prompts and Claude's outputs, on a qualified basis with restrictions for Covered Models. The JSON schema that you send in `output_config.format` is cached temporarily for optimization purposes, for up to 24 hours since last use. That window is measured from the most recent use of the schema, not from the first.

Strict tool use, where you set `strict: true` on a tool, is treated the same way. The API compiles schemas into grammars, and strict tools go through the same grammar pipeline as JSON outputs, so the 24-hour caching covers them as well.